The names of the two common Claude multimodel patterns come from the roles inside them. In the first, an executor works alongside an advisor, and hard decisions are escalated from the executor to the advisor. In the second, an orchestrator works with workers, and bulk work is delegated from the orchestrator to those workers, which are lower-cost models. Either pattern is a way to pair a lower-cost model with a frontier model on Claude Platform so that the lower rate covers most tokens.